Jonas builds a shared client library that checks prompt sizes for several teams. It stamps the API version onto every request as a header, and he is adding support for Claude on Google Cloud (Google managed).

That platform puts the version elsewhere. In Anthropic's example of the Token Count API, which counts a Message's input tokens without creating it, the Google managed request sends no `anthropic-version` header. The version goes in the JSON body, in a field spelled with an underscore:

```json
{
  "anthropic_version": "2026-10-21",
  "model": "claude-opus-5-5",
  "messages": [{"content": "Hello, world", "role": "user"}]
}
```

The examples for Google Cloud (Anthropic managed) and Microsoft Foundry use the hyphenated header instead:

```bash
-H 'anthropic-version: 2026-10-21'
```

The value is `2026-10-21` in all three. Jonas branches on the platform, writing the body field for Google managed and the header for the other two.